`thinking: {"type": "adaptive"}` selects adaptive thinking, which Claude Haiku 5.5 uses in place of a manually chosen token budget. Leaving the `thinking` field out has the same result. The amount of thinking is then set with `output_config.effort`. The Claude Haiku 4.5 form, `{"type": "enabled", "budget_tokens": N}`, produces a 400 error on Claude Haiku 5.5. A valid Messages API request looks like this:

```json
{
  "model": "claude-haiku-5-5",
  "max_tokens": 16000,
  "thinking": { "type": "adaptive" },
  "output_config": { "effort": "medium" },
  "messages": [{ "role": "user", "content": "..." }]
}
```